Some Claude API keys are scoped to the organization: a personal key or a service account key can be of this kind. An application that authenticates through the Anthropic Python SDK with such a key also states which workspace the request is for. It does so by sending the workspace ID as the value of a request header named `anthropic-workspace-id`.